`low` is the effort level at which Claude Haiku 5.5 responds most quickly. In a customer support agent built on the Claude API, this level suits two kinds of work: chat and short tool tasks. Claude Haiku 5.5 enters the picture when a support agent's replies remain too slow because of retrieval-augmented generation (RAG), tool use or long prompts, even after the effort level was lowered on Claude Opus 5.6.